**Is the Claude apps gateway header limit still 16 KiB?**

*My notes say the Claude apps gateway rejects request headers above 16 KiB. One developer who is in lots of identity provider groups gets `431` errors after signing in. Is that the limit they're hitting?*

Only if your gateway is older than v2.1.284, since those versions answer `431` above 16 KiB. From v2.1.284, the gateway answers `431` when a request's headers total more than 256 KiB. If you set `limits.max_request_header_bytes`, the threshold is that value instead. Membership in many identity provider (IdP) groups is a known trigger for this error after sign-in, so check your gateway version and that setting to learn which limit applies to the developer.